**Q: My understanding is that after cwc-makers setup the Cardputer pairs with Claude Desktop over Bluetooth. Is that correct?**

Yes. Onboarding with the cwc-makers plugin ends with the M5Stack Cardputer-Adv working as a pocket computer that pairs with Claude Desktop over BLE, which stands for Bluetooth Low Energy.

Two different connections are involved. During setup, the device is plugged in over USB-C, and you type `/maker-setup` in Claude Code so that Claude can flash UIFlow 2.0 firmware and install the Claude Buddy + Hello + Snake app bundle. BLE is the link that the finished device uses to pair with Claude Desktop.